`include_inherited=true`, used on the Claude Tag List Slack Channels endpoint (GET `/v1/organizations/claude_tag/slack_channels`, beta Claude API), makes each listed channel's `settings` hold what applies in that channel. If a settings level could not be read, the request fails with 503 rather than resolve against it. The parameter also affects paging: a `page` cursor resumes only a request that has the same `include_inherited`.